Oak National Academy states that it does not store a user's personal data or their pupils' information through the connection between Oak and Claude. The statement appears in the Oak connector's Claude marketplace listing under the heading "Safe and in your control". It concerns what Oak itself stores by way of this connection.